Consultation entitlements, consultation topics, valid locations and attorney availability each have a tool named after them in one Claude marketplace connector. Entitlements correspond by name to `check-attorney-consultation-entitlements`, topics to `get_consultation_topics`, locations to `get_valid_locations` and availability to `get_attorney_availability`. These four belong to the LegalZoom connector for Claude, whose listing says it routes users to LegalZoom's network of vetted attorneys when a matter requires professional expertise.